Three AWS credential values appear when Anthropic's curl example creates an external key config on Claude Platform on AWS: an access key ID, a secret access key and a session token. The first two go to curl's `--user` option, where they sign the request to the beta Create External Key endpoint with AWS Signature Version 4. The session token travels separately, in its own HTTP header:

```bash
-H "x-amz-security-token: $AWS_SESSION_TOKEN"
```

That header is named `x-amz-security-token`.